A nonprofit director has twelve slides for a board meeting and a nagging sense that the argument jumps around. She also suspects a slide or two is missing between the problem and the funding request.

The auxi plugin in the Claude marketplace covers both concerns. Through the auxi add-in, Claude works directly in her open PowerPoint presentation, where it can review the deck's storyline and draft new slides with Darwin, the name the plugin uses for its slide-drafting feature. Among the plugin's listed tools are `darwin_generate_slides` and `darwin_add_slides`. Before she starts, she needs an active auxi license and Microsoft PowerPoint with the auxi add-in installed, running and signed in, and the board deck must be open.